**`npm:` and `jsr:` specifiers in an Agent Skill's Deno scripts**

`npm:` and `jsr:` are Deno import specifiers that make a script in an Agent Skill self-contained by default. `npm:` loads npm packages and `jsr:` loads Deno-native packages. Versions follow semver: `@1.0.0` is exact and `@^1.0.0` is compatible. Dependencies are cached globally, and `--reload` forces a re-fetch. Packages with native addons (node-gyp) may not work, while those shipping pre-built binaries work best.

```typescript
import * as cheerio from "npm:cheerio@1.0.0";
```

```bash
deno run scripts/extract.ts
```